**Q: I manage properties in AppFolio. Is there some way to work in it from Claude?**

Yes. AppFolio Realm-X is a connector listed in the Claude marketplace, meaning an add-on that links Claude to an outside service, which here is AppFolio. Its tagline is "Operate your portfolio directly from Claude," and the listing invites AppFolio users to "Use Claude to get real work done in AppFolio." The marketplace page, at claude.com/marketplace/plugins/appfolio-realm-x, carries an "Add to Claude" link. The listing presents the connector as a way to extend the AppFolio experience to Claude, so that a user can get work done wherever they work best.